# Archive or delete? Choosing the call for four beta resources in the Anthropic Rust SDK

Dreams, tunnel certificates, federation issuers and external keys are all beta resources in the Anthropic Rust SDK (anthropic-sdk-rust), and only one of the four has a delete method.

**External keys: use `delete`.** On `client.beta().organization().external_keys()`, `delete(ExternalKeyDeleteParams)` sends `DELETE /v1/organizations/external_keys/{external_key_id}` and returns `ExternalKeyDeleteResponse`. At that same path, `retrieve(ExternalKeyRetrieveParams)` is a GET and `update(ExternalKeyUpdateParams)` is a POST. At `/v1/organizations/external_keys`, `create(ExternalKeyCreateParams)` is a POST and `list(ExternalKeyListParams)` is a GET. Listing yields `Page<BetaExternalKey>`, and create, retrieve and update each yield `BetaExternalKey`.

**Dreams: use `archive` or `cancel`.** `client.beta().dreams()` offers `archive(DreamArchiveParams)` at `POST /v1/dreams/{dream_id}/archive` and `cancel(DreamCancelParams)` at `POST /v1/dreams/{dream_id}/cancel`. Its remaining methods are `create(DreamCreateParams)` (`POST /v1/dreams`), `retrieve(DreamRetrieveParams)` (`GET /v1/dreams/{dream_id}`) and `list(DreamListParams)` (`GET /v1/dreams`). All return `BetaDream` except `list`, which returns `Page<BetaDream>`. Update and delete are both absent.

**Tunnel certificates: use `archive`.** `client.beta().tunnels().certificates()` works under `/v1/tunnels/{tunnel_id}/certificates`, where `create(CertificateCreateParams)` posts and `list(CertificateListParams)` gets. `retrieve(CertificateRetrieveParams)` is a GET with `/{certificate_id}` appended, and `archive(CertificateArchiveParams)` is a POST with `/{certificate_id}/archive` appended. The type is `BetaTunnelCertificate`, wrapped in `Page<...>` for `list`.

**Federation issuers: use `archive`.** With `client.beta().organization().federation().issuers()`, `archive(IssuerArchiveParams)` sends `POST /v1/organizations/federation_issuers/{federation_issuer_id}/archive`. `create(IssuerCreateParams)` (POST) and `list(IssuerListParams)` (GET) use `/v1/organizations/federation_issuers`, while `retrieve(IssuerRetrieveParams)` (GET) and `update(IssuerUpdateParams)` (POST) add `/{federation_issuer_id}`. A `BetaFederationIssuer` comes back from each, and `list` gives `Page<BetaFederationIssuer>`.